Hana runs engineering for a small language school. She has one developer and no time for him to design video tiles, mute buttons and attendee lists. She asks whether Zoom offers something with those pieces already built.

According to the `ui-toolkit/web` skill in the partner-built Zoom plugin (anthropics/knowledge-work-plugins repository), the answer is the Zoom Video SDK UI Toolkit. The skill describes it as a pre-built video UI library for the web that renders complete video conferencing experiences with minimal code.

The skill contrasts it with the raw Video SDK. With the UI Toolkit, it says, developers get a ready-to-use video interface out of the box and do not need to build video layouts, controls or participant management. Hana's developer would supply a page element and a configuration object, then call `uitoolkit.joinSession(container, config)` to render the session.